Some Model Context Protocol (MCP) features are still present in the specification even though their removal has been scheduled and a migration path has been written down. A team starting a new implementation SHOULD NOT adopt such a feature. A team whose implementation already uses it SHOULD migrate before the earliest removal date arrives. Under the lifecycle policy of SEP-2596, created on 2026-04-17, this state is called Deprecated.